**`No unattended limit is set`**

`No unattended limit is set` is a line that a Claude Desktop remote server writes to `remote-server.log` on a Linux SSH host. If you meant to limit how long Claude Code engines run with no connection, it calls for two checks: that `/etc/claude-desktop-ssh/settings.json` exists, and that it has an `unattendedLimitMinutes` key spelled exactly that way. A correct file for a 60-minute limit, which needs Claude Desktop 6.6395.0 or later on each device, contains:

```json
{"unattendedLimitMinutes": 60}
```